**Which file hash to trust when two disagree**

The Claude Compliance API can give two MD5 values for one file, and they may not match. One was recorded at upload time and appears in lowercase hex as the `md5` field of Get file metadata (`GET /v1/compliance/apps/chats/files/{claude_file_id}`). The other is computed over the exact bytes served during a download and is encoded as base64 per RFC 1864. That second value wins a conflict, and it is delivered in the `Content-MD5` header of the sibling `/content` endpoint.